**If I commit `enabledPlugins` to the repo, does my team get the plugins installed?**

*I added our plugins to `.claude/settings.json` and told everyone they were set. Was I wrong?*

Partly. In Claude Code project settings, `enabledPlugins` turns plugins on for everyone in the repository, but it doesn't install them, so each user still has to install them.

The same key, which maps `plugin-name@marketplace-name` to `true` or `false`, has other uses in other files. User settings, `~/.claude/settings.json`, hold your personal plugin preferences. Local settings, `.claude/settings.local.json`, hold per-machine overrides, and they are gitignored when Claude Code saves a setting there.